Destroying or replacing an environment managed by the Anthropic Terraform provider takes two steps, because either operation deletes the environment and Terraform refuses both by default. The refusal comes from `deletion_protection` on the `anthropic_beta_environment` resource, which is `true` unless changed. The first step is to turn it off and apply that change:

```terraform
deletion_protection = false
```

Only after that apply can the destroy or replacement go ahead.